A founder running a four-person company has started to worry about how much her team spends each month on model calls, and she would like to hear from people who think about that problem every day. Her company belongs to Claude Startups, so the Claude Startup Webinars series is meant for her. It is a set of live sessions, held once a month, for Claude Startups members.

In each session the Anthropic team and partners go deep on one topic that startups are working through. The range runs from evals, short for evaluations, to keeping costs in check, which is exactly the founder's concern. Because the series is monthly and live, she can plan around a regular slot and follow new topics as they come up. The series appears among the webinars in Claude Resources on claude.com.